**Worked example: pricing a research job on Claude Fable 5.2**

A team runs a research job on Claude Fable 5.2 and wants to estimate its cost. The model's base prices are $8 per million input tokens and $40 per million output tokens. The unit is abbreviated MTok.

*Step 1: the plain cost.* The job sends 10M input tokens and receives 1M output tokens.

- Input: 10 × $8 = $80
- Output: 1 × $40 = $40
- Total: $120

*Step 2: the Batch API.* Batch requests are discounted 50% on input and on output alike. Submitted that way, the same job costs $40 + $20 = $60.

*Step 3: prompt caching, priced without the batch discount.* Caching has separate prices for writing tokens to the cache and reading them back. On Claude Fable 5.2, a 5-minute cache write is $10 / MTok, a 1-hour cache write is $16 / MTok, and a cache read is $0.20 / MTok. Suppose the 10M input tokens are really one 0.5M-token body of material sent twenty times, written once and read nineteen times.

- One 5-minute write: 0.5 × $10 = $5
- Nineteen reads: 9.5 × $0.20 = $1.90
- Input total: $6.90, against $80 uncached

With a 1-hour write, the first line becomes 0.5 × $16 = $8 and the input total is $9.90.

*Step 4: do not reuse the ratio blindly.* The $0.20 read price is 2.5% of Claude Fable 5.2's $8 input price. That percentage also holds for Claude Mythos 5.2, Claude Fable 5.1 and Claude Mythos 5.1. Claude Opus 5.6, Claude Opus 5.5, Claude Sonnet 5.6 and Claude Sonnet 5.5 charge 5% of base input for a read, and other models charge 10%.